The `-p` flag runs Claude Code in non-interactive mode, and in that mode Claude Code never asks for consent to spend usage credits on a Fable model. The same is true in an Agent SDK application that doesn't show the consent prompt. Depending on your plan and seat tier, Fable usage can bill to usage credits instead of your plan's included limits, and when a Fable request in either setting would bill that way, Claude Code bills it without asking.